Mei's team built an MCP tool that looks up warehouse stock, and she wants each new runner image checked for it automatically. Her first attempt printed Claude's free-form answer for a person to read.

Claude Code's example test script for self-hosted environments (public beta, Team and Enterprise plans) asserts on sentinel phrases instead. Each prompt asks Claude to say an exact string, and the script looks for that string in the captured reply:

```bash
TURN1="e2e-probe-$(date +%s)-$$: say exactly 'ok: custom tools are reachable' and nothing else"
EXPECT1="ok: custom tools are reachable"
TURN2="e2e-probe-followup-$(date +%s): say exactly 'ok: follow-up delivered' and nothing else"
EXPECT2="ok: follow-up delivered"
```

These four values are meant to be replaced with whatever exercises your setup. Mei rewrites `TURN1` to ask Claude to run her custom MCP tool and sets `EXPECT1` to a string from the tool's expected output.